A personal CRM, meaning a system for managing contacts and relationships, is one of the things an Airtree Partner linked to the venture firm's AI tooling. Jackie Vullinghs built it using Claude Code. Vullinghs's stated view is that the more systems are connected, the more value the tool delivers, and the tool meant by that claim, the one the CRM connects to, is Claude Cowork.